**Is there a Claude plugin that lets me compare prices across several big stores at once?**

Yes. Shopping by Supraise is a plugin listed in the Claude marketplace that lets Claude shop for you across major US retailers. Its listing names Amazon, Walmart, Target and Best Buy, and says that more retailers are covered as well. The idea is to bring those stores into one place, so that you can compare prices for a product or look for a gift without visiting each store separately. Payment is handled on Supraise, the service behind the plugin. The listing has an "Add to Claude" link for adding it.